**Activating a flag-file hook**

A flag-file hook, as described under Temporarily Active Hooks in the plugin-dev toolkit's hook-development reference, is a Claude Code hook that works only while a particular file exists. In the example that file is `.enable-security-scan`. Creating it enables the hook, and deleting it disables the hook:

```bash
# Enable the hook
touch .enable-security-scan

# Disable the hook
rm .enable-security-scan
```

The reference attaches a warning to these commands: Claude Code must be restarted after flag files are created or removed for hooks to recognize the change.